`SSL_CERT_FILE` and `SSL_CERT_DIR` are honored by Claude Code's self-hosted Agent Proxy when it verifies certificates. The proxy checks the Anthropic API, and the hosts that your sessions call, against the trusted certificates of the machine it runs on, and it respects these two variables as well. When the proxy runs from a minimal container image, that image must include CA (certificate authority) certificates.